**What Remote Control does while the login service is silent**

An unreachable login service, a timed-out request, or a service failure that doesn't reject your login all leave Claude Code's refresh of the saved claude.ai login unanswered. From v2.1.238 on, one such miss doesn't end a Remote Control connection. Claude Code leaves the connection up and repeats the refresh for as long as the connection's short-lived credential remains valid. The retries have a deadline, which is the expiry of that credential. If the service is still silent then, Remote Control stops and the reported cause is `OAuth token refresh failed`.